A technical writer, Joaquín, is bundling a product manual into one set of instructions for AI clients. The folder holds 700 files, and he wonders whether every application will load it.

He is authoring a skill, a directory with a `SKILL.md` file and supporting files, served through the MCP Skills extension (`io.modelcontextprotocol/skills`). Servers SHOULD NOT exceed 512 files or 16 MiB per skill, and `SKILL.md` counts toward both figures. Hosts, the applications that load skills, MUST support skills up to these limits and MAY support larger ones.

At 700 files, Joaquín's skill depends on optional host behavior. Trimming it, or splitting it into skills that each stay within 512 files and 16 MiB, puts it in the range that conforming hosts must handle. SDK and host support for the extension is still being implemented.